The new Claude experience has no web search toggle. Instead of waiting for the user to switch Web Search on, Claude searches the web on its own when doing so helps. During gift shopping, for example, a user of the new experience can ask for specific products, local store availability, or ideas based on current trends and reviews without first enabling a setting.